**My understanding was that Claude's reasoning happens off to the side and doesn't use up context space. Is that right?**

That's mistaken. On the Claude API, thinking (the reasoning Claude does before it answers) counts against the context window, so include it when you plan how much a conversation can hold. Which thinking blocks from earlier turns stay in the context depends on the model. Those that stay count as input at the full thinking's length, not the summary's.

Thinking block clearing removes blocks from earlier turns. It has two costs: Claude loses that reasoning, and the prompt cache misses from the first cleared block. The counting rules are in the Thinking context and caching reference: https://platform.claude.com/docs/en/build-with-claude/thinking/reference/context-and-caching.